`export-messages`, a skill included in the Conversations & SMS for GoHighLevel plugin from MakeBox, reads all GoHighLevel messages from a given period. It turns them into three things for review: a table, numbers and topics. The skill is intended for requests in which someone asks to export or download messages, SMS or emails from GoHighLevel.